**My Rust CLI should label Claude's reasoning separately from its final answer. How can I tell them apart in the response?**

Work with the reply's content blocks, the typed pieces that make up a message. In the Anthropic Rust SDK (in beta), `message.text()` returns a reply's text, and anything else, thinking included, is read by looping over `&message.content` and matching on `ContentBlock` variants. A thinking block exposes its content as `block.thinking`, and a text block as `block.text`. A final `_ => {}` arm skips the block types you aren't displaying.

```rust
let message = client.messages().create(params).await?;
for block in &message.content {
    match block {
        ContentBlock::Thinking(block) => println!("Thinking: {}", block.thinking),
        ContentBlock::Text(block) => println!("{}", block.text),
        _ => {}
    }
}
```